Planned room for spiky work is one of the considerations in setting Claude Enterprise spend caps. It applies to groups whose load comes in peaks, such as month-end analyses or seasonal work. Such a group gets either a higher group cap or per-member overrides (individual limits) that are set for the spike and removed afterward. Either option takes the place of repeated emergency approvals.